Henrik, who maintains an order-tracking service, finds that it has gone quiet. He needs to tell whether someone edited the notification target it depends on or removed it entirely.

The Claude Compliance API activity feed distinguishes the two cases for webhook endpoints. `platform_webhook_endpoint_updated` records that an endpoint's configuration was updated, while `platform_webhook_endpoint_deleted` records that an endpoint was deleted. He can ask for both types together through the `activity_types[]` filter, which cannot be combined with `exclude_activity_types[]`:

```
GET /v1/compliance/activities?activity_types[]=platform_webhook_endpoint_updated&activity_types[]=platform_webhook_endpoint_deleted
```

Both activity types carry `webhook_endpoint_id`, the tagged endpoint ID such as "wep_01HX...", plus an optional `workspace_id`. Henrik looks for his endpoint's ID in the results and reads the `type` to see whether it was changed or removed.